Sixteen is the maximum number of arbitrary string key-value pairs that a Claude Managed Agents deployment carries as metadata. Terraform reads that map as `metadata`, alongside the deployment's identifier, human-readable name, description, creation time and last update time in `id`, `name`, `description`, `created_at` and `updated_at`. These are read-only attributes of `anthropic_beta_deployment`, a data source that ships in the public beta Anthropic Terraform provider.

```hcl
output "deployment_metadata" {
  value = data.anthropic_beta_deployment.example.metadata
}
```